**The Claude Code plugin validator complains about letter case and about Windows opening another file. Everything works on my machine, so why does it care?**

Working on your machine doesn't guarantee the same result on another operating system. `claude plugin validate` prints one of these messages when a path can open a different file depending on the operating system:

- `differ only by letter case or Unicode form`
- `Windows can open this path as another file`

Someone installing your plugin on a different system could therefore get a file other than the one you meant. The fix is to change the name or path in the way the message tells you, then run `claude plugin validate <path>` again until it prints no errors.